Building a sales agent or product on Claude involves three things in Anthropic's description. Tools are plugged in over MCP, which links Claude with conversation-intelligence, engagement, and CRM workflows. Work such as outreach drafting, call scoring, or account enrichment is run in parallel by specialized subagents. Deployment controls come from sandboxed containers plus SDK-supported audit logging, network controls, and credential isolation. The route for embedding Claude this way is the API and Agent SDK.